Using 20 to 25% fewer output tokens while matching Opus 5 on high effort was the result that one early tester reported for Claude Opus 5.5. The tester described Opus 5.5 as "the first model we'd default to at medium effort." Those figures come from testing at Factory, and the person quoted by Anthropic is Zimu Li, a Member of Technical Staff there.